Attachment of a customer-managed encryption key (CMEK) works in one direction only. CMEK is the optional feature in which an organization creates a key in its own AWS KMS, Google Cloud KMS, or Azure Key Vault, and Anthropic uses that key to encrypt certain data at rest that Claude stores. After the key is attached, two actions are ruled out: removing the key and replacing it with a different key. An organization should therefore settle which key it wants before attaching anything.